**The adoption metric for Claude Tag**

The adoption metric is the fraction of Claude Tag's queries that route through Anthropic's governed data layer rather than ad hoc SQL. Anthropic's data team wrote on August 13, 2026 that it turned out to be the single most actionable number the team tracked for its Slack data analytics agent. A dip for a domain, the team said, almost always means either that a skill file has drifted or that a new class of questions has appeared that the semantic layer doesn't cover.